**Q: I tacked the plugin hint onto the end of my "Deploy finished" log message and Claude Code does nothing with it. I thought it scanned all output for the tag?**

Claude Code ignores a `<claude-code-hint />` tag that is embedded mid-line. The tag, which your CLI writes to stderr to recommend a plugin from an official Anthropic marketplace, must occupy its own line.

This form is ignored:

```text
Deploy finished <claude-code-hint v="1" type="plugin" value="example-cli@claude-plugins-official" />
```

This form is valid:

```text
Deploy finished
<claude-code-hint v="1" type="plugin" value="example-cli@claude-plugins-official" />
```

End your previous message with a newline, write the tag with nothing before or after it, and finish with another newline.